A tutoring program has lengthened its training period, and the administrator plans to fix one paragraph in the onboarding guide and call it done. That risks leaving the other volunteer documents out of step.

The materials Claude creates for a volunteer management system refer to one another. The onboarding guide mentions roles from the role descriptions document, the communication templates use language from the handbook, and the tracking system aligns with the defined roles. For that reason, Claude Academy advises reviewing related materials whenever one document is updated. When a policy changes, Claude can make the edit on request, for example: "update the training timeline in the onboarding guide to reflect the new 6-week schedule". After that change, the administrator should read through the role descriptions, templates and tracker to confirm that they still agree with the guide.